**On older Claude models I set budget_tokens to control reasoning. How do I do that with Claude Opus 5?**

The manual `budget_tokens` mode is called extended thinking, and it belongs to earlier models. Claude Opus 5 (`claude-opus-5`) uses adaptive thinking instead. With adaptive thinking, the model itself decides how much to think, and you steer that decision through the effort parameter. On the Claude API, effort for Claude Opus 5 defaults to `high`, so that is the level you get when you leave the parameter unset. The default varies by model: Claude Opus 5.6, the current Opus model, defaults to `medium`.